**The `/mcp` view in Claude Code**

`/mcp` is the Claude Code command that displays information about MCP servers. Version 1.0.18 (June 9, 2025) gave it a detailed display of each server's tools, and that release also added auto-reconnection for MCP SSE connections when they disconnect. Version 1.0.44 (July 7, 2025) extended the view to show tool annotations and tool titles, and it added support for MCP tool results of the `resource_link` kind.